**Which release covers asynchronous tools and custom tool policies**

Setting a permission policy on a custom tool in Claude Managed Agents relies on the `permission_policy` field, and Managed Agents sessions and deployments carry a field called `async_tools`. TypeScript code that reads `status` from a tool result, uses the `wait_20261101` tool or checks `capabilities.async_tools` depends on the same release. All of these names entered the Anthropic TypeScript SDK on 2026-12-09 with version 1.19.0, under the heading of async tools and Managed Agents custom tool policies.